Claude Fable and Claude Mythos contribute five models to the availability list for server-side fallback, the beta Messages API feature that retries a refused request on another model. The Fable entries are Claude Fable 5.2, Claude Fable 5.1 and Claude Fable 5. The Mythos entries are Claude Mythos 5.2 and Claude Mythos 5.1. The listing applies to the Claude API and to Claude Models on Google Cloud (Anthropic managed), and certain Opus and Sonnet models appear on it as well.